**My pipeline copies Claude's cited answer, blocks and all, into the user turn of a follow-up request. Since switching to API version `2026-10-21` it gets a 400. Why?**

The copied citations are the likely trigger. Under Claude API version `2026-10-21`, a `user` message fails validation if it contains a `text` block whose `citations` field is non-empty, and the API returns 400 `invalid_request_error`. The rule is about that exact combination: the `user` role, a `text` block, and `citations` with something in it. When you move the answer into a `user` message, carry over the text and leave the citation entries behind. Retrying the request unchanged won't work, because a 400 isn't a retryable error.